A nonprofit's database administrator wants to record each donor's preferred program, but first has to check whether a field for it already exists and which choices it allows. HubSpot calls such fields properties, and the HubSpot plugin's API reference in anthropics/claude-tag-plugins covers them under the Properties API.

Two reads answer the first question. One returns all properties for an object type, and the other returns a single property's full definition, including its `options[]`:

```
GET /crm/v3/properties/{type}
GET /crm/v3/properties/{type}/{name}
```

If nothing fits, the administrator creates a custom property by posting to the object type's path:

```
POST /crm/v3/properties/{type}
{name, label, type, fieldType, groupName, options?}
```

In that body only `options` is marked optional. For donors kept as contacts, `{type}` in the path is `contacts`.